Priya maintains an open-source date-parsing library. She asked Claude, in a pull request thread, to fix a failing edge case, and she keeps scrolling to the bottom expecting a fresh reply for each step. None arrives, and she wonders whether the work has stalled.

She should look at the comment Claude already posted. Claude Code Action (`anthropics/claude-code-action`), the GitHub action that lets Claude answer questions and implement changes on pull requests and issues, configures Claude to update a single comment instead of creating new ones. The reason is to avoid cluttering PR and issue discussions. Every response goes into that same comment, including progress updates and the final result, and checkboxes in it show task progress. To follow the work, Priya watches that one comment change and reads the final answer there.